**Two system messages side by side**

Consider this pair inside a Claude API `messages` array, where one entry holds text and the other holds only an effort level:

```json
{"role": "system", "content": "Answer in one sentence."},
{"role": "system", "content": [], "output_config": {"effort": "low"}}
```

Because they are adjacent and the first has content, each one must obey the placement rules for mid-conversation system messages. The second entry is a per-message effort change, a beta feature on select Claude models that requires the `mid-conversation-output-config-2026-07-01` beta header.